**Not asking a user twice about the same kind of call (Claude Agent SDK)**

A user who approves a tool call may also want matching calls to go through without another prompt. The `canUseTool` callback, which answers Claude's approval requests, already receives proposed rules for this on its third argument. Returning one in the allow result applies it. Those entries have the type `PermissionUpdate` and sit in the `suggestions` array, and the return field is `updated_permissions` in Python or `updatedPermissions` in TypeScript. An exception applies in TypeScript: requests marked `suppressAlwaysAllowRule: true` (Agent SDK v0.3.268 or later, not carried in Python) shouldn't get the always-allow option.